**Coding agent, still on Claude Haiku 3.5, heading to Claude Haiku 5.5. What happens to the tools?**

Three tool changes apply when you start from Claude Haiku 3.5 or Claude Haiku 3:

- Code execution: leave `code_execution_20250522` and use `code_execution_20250825` or later.
- Text editor: move to `text_editor_20250728`.
- String matching: if your code compares tool call string parameters exactly, allow for trailing newlines.

The third is a change in your own handler and not in a version string, so a search for tool names won't find it. These edits come on top of the changes that every starting model needs for Claude Haiku 5.5, such as replacing `computer_20250124` with the `computer_toolset_20260801` toolset if your agent uses computer use.